**Q: I got the Chat SDK × Claude Managed Agents quickstart running, but answers show up in one block and never stream. That means my install is broken, doesn't it?**

Not necessarily, since that behavior is expected for some organizations. The streaming comes from token previews, called `event_deltas`. According to the README of `managed-agents/chat-sdk` in anthropics/claude-quickstarts, these previews are gated per organization while the 2026-07-01 Managed Agents update rolls out. If your organization doesn't have the gate, everything in the quickstart still works, and the difference is that replies arrive whole instead of streaming.